**I'm new to Carbone and noticed templates use both `{d.something}` and `{c.something}`. Those are two different kinds of tag, right? And does the Carbone Skill for Claude handle both?**

Yes on both counts. In the Carbone templating language, data tags are written as `{d.path}` and complement tags are written as `{c.path}`. The Carbone Skill, the official Carbone reference plugin in the Claude marketplace, covers both forms as part of what its listing calls the full syntax:

```
{d.path}   data tag
{c.path}   complement tag
```

The same syntax coverage extends to aliases, i18n (internationalization) translations and in-template options.